A florist's ordering agent switches tabs at the moment a wholesaler's spreadsheet finishes saving. A successful `switch_tab` result allows no text of yours, so how does Claude hear about the file?

In the browser use tool (`browser_toolset_20260801`), the Claude API writes that text. Each download entry in the `state_changes` of your `browser_state` block becomes one line, in the order you listed the entries. The lines come after the result's text, separated by a blank line, and ahead of any Tab Context footer (the rendered tab list). Every kind of member result carries them, `zoom` and tab-management results included. A completed download reads like this:

```text
Download completed with download_id: dl-1, URL: "https://example.com/pricing/price-list.csv". Saved to "/home/user/downloads/price-list.csv". Size: 48213 bytes.
```

Send the `download_completed` entry on the `switch_tab` result, and write no description of your own.